Branching on whether a raw JSON value is null, missing, a boolean, a number, a string, an array or an object is done with a visitor in the Anthropic Java SDK. The matching hooks are `visitNull`, `visitMissing`, `visitBoolean`, `visitNumber`, `visitString`, `visitArray` and `visitObject`, and they belong to `JsonValue.Visitor`, which `JsonValue.accept(...)` takes. A type with no override falls through to `visitDefault`. That fallback throws by default and can be overridden, so the numbers-only visitor below throws when `secretPropertyValue`, a `JsonValue`, holds a string.

```java
String result = secretPropertyValue.accept(new JsonValue.Visitor<>() {
    @Override
    public String visitNumber(Number value) {
        return "It's a number!";
    }
});
```